First orders in the window, from people who have never bought, define an acquisition push. Activity a month later, among people who were inactive for a set period, defines a win-back. An add-on or sell-through, among people with an upcoming date, defines a pre-arrival or last-call send. Audience and objective are the only things that change from one of these shapes to another, according to the `marketing-campaigns` skill of the merchant agent in Claude Commerce Agents.